**Q: If I leave the tone or the signer blank during the litigation-legal demand intake, it just uses my usual setting, doesn't it?**

It doesn't. The demand-intake skill in Anthropic's claude-for-legal repository tells Claude to ask again when any posture answer is left blank, and not to fall back to a practice-level default. Posture is the step titled "Posture for this matter," which Claude is to ask first, before the core questions. It covers four things: tone, response window, marking and signer. The answers are recorded in the intake file under a `## Posture` section placed before `## Parties`, and they govern both the rest of the intake and the downstream draft of the letter.